Governance, cost allocation, and regional routing can require that each Claude model version goes to its own provider resource. On Amazon Bedrock that resource is an inference profile ARN, on Google Cloud's Agent Platform a version name, and on Microsoft Foundry a deployment name. An enterprise administrator running Claude Code on any of these three platforms gets that version-by-version control by listing the mappings under `modelOverrides` in a Claude Code settings file.